Judges of a student robotics league use an agent to review each team's submitted code. One review comes back in an unexpected format, and the team's folder turns out to contain an `AGENTS.md` file. The organizer looks for a switch that stops this.

In a cloud environment on Claude Managed Agents (beta), reading a file with the `read` tool can also load `CLAUDE.md` and `AGENTS.md` files as instructions. They are picked up from the directory of the file being read and from each parent directory, up to the sandbox's working directory.

No separate setting turns this off. The only control is disabling `read`, which in the agent toolset means leaving it out of `configs` when `default_config.enabled` is `false`. If the reviewer keeps `read`, every submission has to be treated as untrusted input, as does any repository, package or archive that outsiders can write.